**Keeping an agent's reads and writes in one database**

An agent that searches one system and records its decisions in another needs an extra integration and an extra credential, and its view of the data can drift between them. The human-in-the-loop fraud-review agent in the Claude Cookbook (June 22, 2026) avoids that split. Running on Claude Managed Agents, it retrieves from a cluster and persists its verdicts and audit trail back to that very cluster, so all of its work stays durable where its evidence came from. The single engine serving as both retrieval store and write-side system of record is MongoDB Atlas.